Tracking one eval case across every version of a Claude app calls for the scores in a single row, side by side, with marks where a score went up or down. Finding patterns among many cases calls for either sorting or grouping, and the grouping uses each case's first tag, `tags[0]`, showing a mean per group. The per-case table provides this on an extra results page for a hillclimb (eval-driven improvement in rounds), built in addition to `report.html`.